Two token numbers appear in the Ruby request below: 16000 for `max_tokens` and a separate total of `64_000`. The second one is a task budget, a Claude API beta feature. The Anthropic Ruby SDK sends it on the beta messages method with the beta `task-budgets-2026-03-13`, nested as `task_budget` inside `output_config`. The model in this example is Claude Opus 5.6.

```ruby
budget = { type: :tokens, total: 64_000 }

client.beta.messages.create(
  model: :"claude-opus-5-6",
  max_tokens: 16000,
  tools: [...],
  messages: [...],
  output_config: { task_budget: budget },
  betas: ["task-budgets-2026-03-13"]
)
```